**A colleague says the Python `EnvironmentWorker` is the right self-hosted worker wherever you get Claude from. True for Claude Models on Google Cloud (Anthropic managed)?**

Your colleague is wrong about that platform. If you use Claude Models on Google Cloud (Anthropic managed), implement your own worker for self-hosted Claude Managed Agents (beta). Use it instead of the `ant` CLI worker and instead of the SDK workers, which includes Python's `EnvironmentWorker` as well as the TypeScript and Go workers.

Implementing your own means calling the Environments Work endpoints directly and doing what an SDK worker would do: acknowledging each work item, sending heartbeats, returning tool results as events and stopping the item at the end, among other duties. The SDK worker source remains useful as a reference.